**Computer use guidance reused for browser executors**

The computer use tool's guidance covers three topics that also apply to the browser use tool (`browser_toolset_20260801`): optimizing model performance with prompting, managing screenshot history, and implementation best practices. The best practices include action delays, action validation and logging. They are meant for the executor, the application code that carries out each of Claude's browser calls against your own browser automation, just as they are for a desktop implementation.